Checking addresses before release, the developer of a meal-kit recipe scaler sees the product page on `app.example.com` and the sign-in return address on `auth.example.com`. Both belong to the company, so she expects one ownership check to handle them.

It won't. The scaler is a Linked billing app (Claude Platform OAuth, beta), which lets customers pay for its Claude usage, and publishing can require proving the app's domain with a DNS TXT record. That domain is the homepage's hostname without a leading `www.`. A proven domain covers itself and its subdomains, and it stays proven. Because `auth.example.com` is a sibling of `app.example.com`, a homepage on the latter doesn't cover the redirect URI. Setting the homepage to `example.com` or `https://www.example.com` covers both hostnames. Organizations with invoiced billing prove no domain.